**Summing `usage` to price a single pass**

The `usage` fields in eval results are the input for costing one pass at one rep in a hill-climb on a Claude-powered app. Add them up across all cases in a recent results file, or in a small sample run if no file exists. Include judge calls when the eval is model-graded. Multiply the sums by the per-token prices of the provider in use; for Bedrock, Vertex or another provider, ask or look the prices up instead of assuming first-party ones. Cached reads cost less than base input, at a price that differs by model.